**I quote print jobs for clients, so rough numbers are no use to me. Are the prices from the Print.com connector for Claude ballpark figures or real ones?**

According to Print.com, they are exact. The company says the Print.com connector for Claude provides real-time pricing and returns an exact price for any specific product configuration, so that quotes are accurate before you commit. The price is tied to the particular configuration that you specify. The connector's tool list includes `get_product_price`, and Print.com names resellers pricing a job as one of the connector's intended audiences.